Enterprise customer experience agents, as Anthropic's October 2026 article on Cresta describes them, have to understand the context embedded in customer interactions. A customer may ask for a refund without saying which purchase they mean, report a billing problem and a login issue in the same message, or request a refund after the return window has closed. Responding correctly may require the agent to check what the customer bought, the refund policy, the account history, or the payment status.